The ClickFunnels connector for Claude sends all of its write actions through one route, the ClickFunnels V2 API. Each of those writes is performed with the permissions of the user who connected the account. So when a user asks Claude to create or update a ClickFunnels record, the change is carried out by way of the V2 API and under that user's permissions.